The Clinical Trial Protocol skill in anthropics/healthcare opens its six-step workflow with two preparatory steps. Step 0, Initialize, collects information about the intervention, such as whether it is a device or a drug and its indication, and writes `intervention_metadata.json`. Step 1, Research, searches ClinicalTrials.gov and finds FDA guidance, producing `01_clinical_research_summary.json`.